**Q: How does tres-erp-rule-suggestions pull the chart of accounts?**

A: It queries `integrationAccount` through the tres-finance MCP server, asking for accounts that are not deleted. The skill, which belongs to the TRES Finance plugin for Claude Code, gives this query for building `chart_of_accounts.txt`:

```graphql
query {
  integrationAccount(isDeleted: false, limit: 500) {
    totalCount
    results { name value type }
  }
}
```

Three fields come back for each account: `name`, `value` and `type`. Claude is told to start the file with a `CHART OF ACCOUNTS (N accounts):` header, group the accounts by `type`, and write each one as `"<name>" (<value>)`, with the name in quotes and the value in parentheses.